`OTEL_LOG_TOOL_CONTENT` and `OTEL_LOG_TOOL_DETAILS` are Claude Code OpenTelemetry variables, both off by default. The first adds tool content to trace spans, and the second adds tool input arguments and parameters. In Code Mode, where code can read output without returning it to Claude, either variable lets the telemetry backend receive that unreturned output. An administrator should therefore review these two variables separately from `OTEL_LOG_RAW_API_BODIES`, which logs raw Messages API request and response bodies.

```bash
# In Code Mode, review these apart from OTEL_LOG_RAW_API_BODIES
export OTEL_LOG_TOOL_CONTENT=1
export OTEL_LOG_TOOL_DETAILS=1
```